A developer building a permit-application assistant for a city office has an Agent Skill that fills out PDF forms, and needs it to work out where each box sits on the page. An Agent Skill is a directory holding a `SKILL.md` instruction file plus optional scripts and reference files. When a Skill's inputs can be rendered as images, the recommended approach is to have Claude look at them, because Claude's vision capabilities help analyze layouts and structures. The developer adds these steps to the instructions:

````markdown
## Form layout analysis

1. Convert PDF to images:
   ```bash
   python scripts/pdf_to_images.py form.pdf
   ```

2. Analyze each page image to identify form fields
3. Claude can see field locations and types visually
````

The `pdf_to_images.py` script is not supplied, so the Skill's author has to write it. The page images it produces let Claude identify field locations and types by sight.